**Q: Can the Astravue App delete things from Claude, or only add and edit?**

It can delete. The Astravue App's listing in the Claude marketplace includes deletion tools such as these:

```
astravue_delete_attachment
astravue_delete_checklist_item
astravue_delete_custom_field
astravue_delete_custom_field_option
astravue_delete_filter
```

By their names, they remove an attachment, a checklist item, a custom field, a custom field option and a filter. The listing also has `astravue_bulk_delete_tasks` among its bulk tools. Two of the listing's statements are relevant when removing items: every request runs with your own Astravue permissions, and write actions are explicit and scoped to the work items you name.